It is the first week of school, and a civics teacher has no quiz scores or work samples yet. She still wants leveled materials and asks what assumptions they will rest on.

When no formative assessment data is available, the social studies reference of Anthropic's `k12-lesson-differentiation` skill gives Claude default tier profiles under rule R8:

- **Below:** content vocabulary gaps are likely, and the sourcing routine is not yet internalized. This tier is scaffolded with a guided annotation frame, which is pre-structured with prompts rather than pre-filled answers, plus a word bank.
- **At:** core vocabulary is mostly in place, and students apply sourcing and contextualization with prompting.
- **Above:** students handle grade-level text independently, apply sourcing and contextualization with some independence, and are ready for corroboration or multi-source tasks.

These profiles are among the defaults applied silently, so she does not need to supply data to get a tiered plan.